**Rotating the Inference hooks signing secret**

Secret rotation replaces the key that Anthropic uses to sign Inference hooks requests, a feature available only to Claude Enterprise organizations. The change is an immediate cutover. Requests signed with the previous secret can nonetheless arrive for about a minute afterward, along with anything already in flight. Have your AI security server, the HTTPS service that verifies requests and returns verdicts, accept signatures from both secrets during the switchover so that these stragglers aren't rejected.